**Is there a way to spend less on Claude Opus 5.5 for coding and still solve more tasks? It sounds too good to be true.**

Escalation did both in Anthropic's measurements. Escalation means running every task at a cheap effort level first and re-running only the failures at a higher one. On Anthropic's SWE-bench Pro subset, Claude Opus 5.5 at `low` followed by `high` on the failures solved 96.4% to 97.5% of tasks across run pairings, for about $0.17 USD. Running everything once at `high` solved 94.8% to 95.8% for $0.29 USD.

The figures were computed task by task from runs of September 19 to 20, 2026. The benchmark is public, so confirm the result on your own tasks.